User profiles on Claude Platform fall outside zero data retention (ZDR). A company that offers ZDR to eligible end customers gets ZDR for those customers' requests on the models that its terms cover, but the profiles whose IDs accompany the requests aren't included. Anthropic explains its handling of them separately, under the topic "What a user profile contains and how Anthropic uses it".